**With `managed-mcp.json` deployed, are the servers in that file literally the only ones Claude Code will run?**

Not quite. The file deploys a fixed set of MCP (Model Context Protocol) servers, but the servers that can still load include more than its own entries:

- The servers the file defines.
- Servers you provide through the `managedMcpServers` managed setting.
- In-process servers registered by the app that started the session, such as the VS Code extension's own server, or the desktop app's connectors and the servers users add to it.
- The built-in Claude in Chrome server, if you allow it alongside the managed set.
- The server Claude Code creates when a mod adds tools.
- On a self-hosted runner with Claude Code v2.1.301 or later, the `claude-code-remote` server with only its repository tools.